An external key config that is still referenced by any workspace cannot be removed; the Claude API refuses the call, even if only one workspace points to it. To remove a config that no workspace references, send an HTTP `DELETE` to `/v1/organizations/external_keys/{external_key_id}`, replacing the placeholder with the key's ID. That operation is named Delete External Key and belongs to the Claude API's beta organization endpoints.